Once a developer building with Claude decides not to write the agent loop, the remaining question is where that loop should run. Keeping it in a process the developer operates points to the Claude Agent SDK. Letting Anthropic host it, along with tool execution and the runtime, points to Claude Managed Agents.